**Worked example: comparing two brands with the Cafeteria connector**

Suppose a researcher on a brand team wants to know how young consumers talk about two brands. The team has a Cafeteria account and uses the Cafeteria connector for Claude. The responses behind the connector come from Cafeteria, which collects answers from young consumers (its term is Gen Next) through short question sessions in the Cafeteria app.

*First request.* The researcher names both brands and asks Claude to compare them. The connector can analyze named brands or topics side by side. For each brand it gives a mention count, the number of unique respondents, and breakdowns by age, gender and state. It also supplies sample verbatim responses, so the researcher can read some of the answers as respondents gave them. Nothing is altered by this request, because the connector's data tools are read-only.

*Second request.* The researcher follows up with a question that Cafeteria's data doesn't cover. Here the connector can show an offer for a custom research table. No request has gone to anyone at this stage.

*The researcher's choice.* If the researcher does not ask for the table, the Cafeteria team is not sent a request. If the researcher does ask for it, the connector sends the request to the Cafeteria team. Notifying the team about a custom table that the user asked for is the only write action the connector has.